# A planning conversation: rewriting the system prompt while adopting Claude Sonnet 5.6

Two engineers are moving Messages API services to Claude Sonnet 5.6.

**Noor:** The migration has me changing our system prompt. Can I ship that with the model switch?

**Dev:** Which model is the service on?

**Noor:** The tutoring bot is on Claude Haiku 5.5. The report writer is on Claude Sonnet 4.5.

**Dev:** Then you get two answers, both because of the prefix check. Whenever you return a `thinking` block, the API confirms that the system prompt, tools and all earlier messages match what preceded it. A mismatch gives a 400 "bound to a different conversation" error by default. The check also covers thinking blocks from Haiku 5.5 and Sonnet 5.5, so the tutoring bot's new prompt belongs in new conversations only.

**Noor:** Some tutoring sessions are open and already edited.

**Dev:** Either finish them on Haiku 5.5 or drop the failing blocks. The same two choices apply to Sonnet 5.5, and to a running conversation that still needs an edit. Dropping means sending the `thinking-binding-controls-2026-08-01` beta header with `prefix_mismatch_behavior` set to `"drop_block"` until the conversation ends. It's a stopgap, since it can raise output tokens.

**Noor:** And the report writer?

**Dev:** From Sonnet 4.5, Sonnet 5, Sonnet 4.6, Sonnet 4 or Haiku 4.5, you can change prompt and tools as you switch. If a conversation already holds blocks from a model with preserved thinking, drop the failing blocks too.

**Noor:** What do I do before any of that?

**Dev:** Make conversations append-only. Search the code for edits to earlier turns and replace each one; instructions or tools, for example, can be changed without an edit. Where a product such as the Claude Agent SDK manages history, you might have nothing to change.